Having nothing to run or maintain is the advantage Anthropic cites when advising enterprises on where Claude Code sessions should run. Self-hosted environments, announced in public beta on Aug 6, 2026, put sessions on an organization's own infrastructure and need a team to own setup and upkeep. For most enterprises, Anthropic's recommendation therefore remained the hosted offering.